**How secrets in plugins reach an SSH remote machine**

A secret stored in a plugin or skill file, such as a plugin's `.mcp.json`, can end up on the remote machine when a user runs Claude Code there through a Claude Desktop SSH session. This happens because Desktop copies files over without redacting them. What it copies is most of the user's enabled user-scope plugins, plus most of their Claude account's enabled plugins and skills. On the remote machine, the copies go in `~/.claude/remote/plugins/`.